# Sent text and saved text: two kinds of connector file entry

Some organizations allow Claude to hand connector text over in a file rather than write it into the conversation. In a remote session transcript from the Compliance API (Claude Enterprise only), that text normally resurfaces as extra `text` entries at the end of the `tool_result` block. A scanner should therefore read tool inputs and tool results both. Local session transcripts never include these entries.

| | Text going to a connector | Connector result saved to a file |
| --- | --- | --- |
| Pointer | `sha256:<hash>:<path>` in the `tool_use` block's `input`, replacing a long text argument | The file's path and a short preview in the result |
| First line of entry | `[Text from file sha256:<hash>:<path>]` | `[Text from file <path>]` |
| Number of entries | One for each reference | One or more |
| Hash to verify | Yes | No |

Neither kind is guaranteed to appear. An entry for sent text can be absent when the call was denied, when the user stopped Claude during the call, when the text was edited before sending, or when the session ran on a self-hosted runner pool. File uploads and attachments carry the same style of reference and receive no entry at all. Entries for saved results can be absent too, for example when the result was too long to show in the conversation.

Appearance alone is weak evidence, since a tool can return text that imitates an entry. For sent text, take an untruncated entry, compute SHA-256 over the UTF-8 text following its first line, and compare it with the hash in `input`.